**Q: I always choose from the `anthropic.ModelClaude...` autocomplete list in my editor. That's the list of models I can use from Go, right?**

It isn't the full list. The Anthropic Go SDK does ship typed `anthropic.ModelClaude*` constants, but they lag behind model launches, and a given release may have constants only for previous-generation models. Picking from autocomplete can therefore leave you on an older Claude model.

Don't choose a model because a constant exists for it. Decide which model you want, then pass its id as a string, such as `Model: "claude-opus-5-6"` for Claude Opus 5.6. String ids work for every model on every SDK version. If you would like a typed constant for a current model, check the SDK release notes before assuming there is one.